**Authenticating to the Claude API as your service account**

To send Claude API requests as the operator service account in Linked billing (Claude Platform OAuth, beta), a back end needs its identity provider to issue a JWT addressed to the right audience. Look at the federation rule to find that value. If the rule names an audience, request the JWT with it. If the rule's audience is empty, request `https://api.anthropic.com`. Both the SDK and the CLI then pick the JWT up from disk, reading whichever file is named by `ANTHROPIC_IDENTITY_TOKEN_FILE`.